`jti_reused` means Anthropic received a JWT with a `jti` claim that had already been exchanged for a Claude API token through Workload Identity Federation. The reason is listed on the Claude Console's authentication history page, `platform.claude.com/keys/workload-identity?tab=history`. Most often a retry loop is resending a cached JWT. The same failure occurs when an SDK refresh rereads a token file that has not been rotated, or when a restarted process presents a token it exchanged earlier.